# Worked example: tracing one MCP tool-change subscription

This trace follows a Model Context Protocol (MCP) client and server on protocol version 2026-07-28, from subscription to refreshed tool list. The server has declared `"listChanged": true` in its tools capability.

**Message 1, client to server.** The client opens a notification stream and uses JSON-RPC ID `4`:

```json
{"jsonrpc": "2.0", "id": 4, "method": "subscriptions/listen", "params": {"_meta": {"io.modelcontextprotocol/protocolVersion": "2026-07-28", "io.modelcontextprotocol/clientInfo": {"name": "example-client", "version": "1.0.0"}, "io.modelcontextprotocol/clientCapabilities": {"elicitation": {}}}, "notifications": {"toolsListChanged": true}}}
```

**Message 2, server to client.** The server sends `notifications/subscriptions/acknowledged`. No other notification for this subscription comes before it.

**Message 3, server to client.** Later the server's tools change. New functionality may have become available, an existing tool may have been modified, or a tool may be temporarily unavailable. The server delivers this on the stream:

```json
{"jsonrpc": "2.0", "method": "notifications/tools/list_changed", "params": {"_meta": {"io.modelcontextprotocol/subscriptionId": 4}}}
```

The `4` in `io.modelcontextprotocol/subscriptionId` is the JSON-RPC ID from message 1. Every notification on the stream carries that tag, so the client can match it to the subscription that produced it. The message has no `id` field of its own. Under JSON-RPC 2.0 notification semantics, no response is expected or sent.

**Message 4, client to server.** The client typically follows with a new request for the updated list, again with the standard `_meta` fields:

```json
{"jsonrpc": "2.0", "id": 5, "method": "tools/list", "params": {"_meta": {"io.modelcontextprotocol/protocolVersion": "2026-07-28", "io.modelcontextprotocol/clientInfo": {"name": "example-client", "version": "1.0.0"}, "io.modelcontextprotocol/clientCapabilities": {"elicitation": {}}}}}
```

This is a separate request with ID `5` and not a reply to message 3. It brings the client's view of the available tools up to date.